Someone on the customer's side has to make the receiving system trust Anthropic's issuer and check that each token's subject belongs to the organization. For a gateway, its operator does this work. For AWS or Google Cloud, the job goes to the IAM administrator, and for an OAuth authorization server it goes to whoever operates that server. This division of work belongs to federated agent access in Claude Tag, where the customer's cloud or gateway administrator handles the customer-side configuration.